**Questions and answers about three categories in the "Powered by Claude" directory**

*What is the directory?*
It is Anthropic's curated list of businesses that use Claude, with entries tagged by category.

*Why would a web host appear under Creative content?*
The directory gives no reason for its tags, but Hostinger's listing describes services, including the AI-powered Hostinger Horizons, designed to make creating an online presence fast, affordable and accessible. InVideo has the same tag. It is an AI-powered platform for creating videos with AI-driven editing, templates and automated workflows.

*How do Interop.io, Julius AI and Snowflake differ?*
All three are tagged Data and analytics. Interop.io concentrates on connection: its enterprise integration platform enables data flow and interoperability between different applications and systems. Julius AI concentrates on analysis, acting as an AI Data Analyst through which anyone can analyze data, get insights and create visualizations. Snowflake's listing covers the data lifecycle end to end, starting with ingesting and processing and ending with building and sharing data and AI applications.

*Which Coding tools entry makes IDEs?*
JetBrains develops professional software development tools and IDEs (integrated development environments), among them IntelliJ IDEA and PyCharm.

*Which Coding tools entries mention governance?*
Qodo and Tabnine both do. With Qodo's unified platform, organizations deploy and govern custom agents across the whole SDLC (software development lifecycle), from initial coding to agentic code review. Tabnine builds AI infrastructure for development teams, embedding context-aware AI directly into the lifecycle and giving organizations control, security and governance.